A custom MCP server, meaning a Model Context Protocol server built for your own purpose, can give Claude Code entirely new capabilities. One example is a server that provides a document conversion tool named `document_path_to_markdown`. With that server connected to Claude Code, Claude can read PDF and Word documents and convert them to markdown format.